The feature lockdown for a ZDR-sensitive workspace is an example IAM policy pattern for Claude Platform on AWS. ZDR stands for Zero Data Retention. The pattern denies `aws-external-anthropic:CreateBatchInference` and `aws-external-anthropic:CreateFile` on a specific workspace, which blocks batch creation and file upload there. It is useful when that workspace handles ZDR data that must not persist server-side. Synchronous inference is left available, so a principal that holds the matching Allow permissions can still send requests to `POST /v1/messages`.